Picture a writing app built on the Claude API with two customers: a freelancer and a marketing firm. Both use Claude through the app, so their requests reach Anthropic under the app developer's organization, alongside the developer's own requests. For Anthropic to distinguish the freelancer's traffic from the firm's, and both from the developer's, the developer uses user profiles, a Claude Platform feature that covers individual people and companies alike.